Detailed instructions for fanning work out to parallel subagents live in the Workflow tool's description in Anthropic's Python orchestration mode example for the Claude API. The messages that toggle the mode therefore state its status and refer back to that tool. One reads "Orchestration mode is still on. Use the Workflow tool; see its standing consent section." Another reads "Orchestration mode is off. The Workflow tool's standard opt-in rule applies again." These mode reminders, `MODE_REFRESH` and `MODE_EXIT`, are mid-conversation system messages and need a model and platform that support them.